**Getting a comparable score for each Claude model**

To learn how many times a Claude model handles your prompt correctly, you need inputs paired with known right answers. Collect inputs that the prompt will encounter, have a human write the correct answer for each one ahead of any model run, and treat each input-and-answer pair as a case. Put each candidate model through the whole collection and score the run by the number of cases answered correctly. That collection of cases, used across all the models being compared, is called an eval.